**Decision guide: which mechanism changes what in a Claude Managed Agents session**

A session in Claude Managed Agents is a stateful interaction with a pre-created agent. The right way to alter it depends on the field and on whether the session already exists.

**You want a different model, system prompt or skill set.** Decide before the session starts, and create it with the `agent_with_overrides` form of the `agent` argument. After creation, `tools` and `mcp_servers` are the only agent-configuration fields open to change. The model configuration, including any `inference_geo` pin, stays as it is for the whole life of the session, and so does the configured `system` field.

**You want to give the agent more system-level instructions partway through.** Send a `system.message` event between turns. It appends context while the configured `system` value remains fixed.

**You want to adjust tools, MCP servers, permission policies or web domain rules.** Call `sessions.update()` with `agent.tools` or `agent.mcp_servers`. Per-tool web settings such as `allowed_domains` and `blocked_domains` are included, and a revised domain list governs the remainder of the session.

**You want to attach vaults, the references to MCP credentials.** Supply `vault_ids` in the create call. The SDK does expose a `vault_ids` parameter on update, but the API refuses it with "Not yet supported".

**You want to edit the session's `title`, `metadata` or `budget`.** These three are not among the agent-configuration fields. They have session-update paths of their own, separate from the update of tools and MCP servers.